Engineers deploy the new credentials after a connect token leaks on a Claude Enterprise MCP tunnel, and they receive them from someone else. Count the clusters and hosts that used the leaked token, because each gets a token of its own, delivered by way of your secrets manager. A revoked certificate authority (CA), if there is one, is replaced once that rollout is done. The person who issues the tokens is an Owner, working in the **Connect tokens** section of the tunnel's page in claude.ai.